**The value of `mcpName`**

`mcpName`, a property in an npm package's `package.json`, holds the name that the Model Context Protocol (MCP) server will have in the MCP Registry, which is currently in preview. When the publisher uses GitHub-based authentication, the value must start with `io.github.my-username/`, where `my-username` stands for the publisher's GitHub username:

```json
"mcpName": "io.github.my-username/weather"
```